**I assumed `trigger` takes a plain number, or maybe a tool-call count. What shape does Claude's compaction expect?**

Neither form is right. `trigger` is an object with a `type` and a `value`, and `input_tokens` is the only supported type, so threshold compaction cannot be keyed to tool calls or anything besides input token count. In the Claude Messages API the edit goes inside `context_management.edits`, and the request needs the beta header `compact-2026-01-12`. With the Python SDK:

```python
response = client.beta.messages.create(
    betas=["compact-2026-01-12"],
    model="claude-opus-5-6",
    max_tokens=16000,
    messages=messages,
    context_management={
        "edits": [
            {
                "type": "compact_20260112",
                "trigger": {"type": "input_tokens", "value": 150000},
            }
        ]
    },
)
```

Here 150,000 matches the default, and `value` must be at least 50,000.